**Next steps after a tres-asset-balance-validation report**

The tres-asset-balance-validation skill, from the TRES Finance plugin for Claude Code, suggests follow-ups once its TRES-versus-DeBank report has rendered. One is to re-run it, rebuilding the report with fresh data at any time. Another is to drill down on any Major discrepancy (a delta over 10%) by inspecting the specific asset across platforms in TRES Finance to identify which chain is out of sync.